**Opal Security and the Claude Compliance API**

Opal Security uses the Claude Compliance API, Anthropic's API for monitoring Claude activity, to show security and IAM (identity and access management) teams how their organization uses Claude. The picture includes MCP (Model Context Protocol) server connections and API keys. Opal also tightens what Claude agents can reach, and it does so by adjusting entitlements in connected systems before over-broad access becomes an incident.